**Passing Zoom's webhook URL check**

To get through the challenge that Zoom issues while a webhook URL is configured, an endpoint returns two JSON fields. `plainToken` echoes the value received in `payload.plainToken`, and `encryptedToken` holds a hash of that value. The hash is HMAC-SHA256 in hex form, with the secret token as the key; the Zoom plugin's RTMS example stores that secret in `process.env.ZOOM_SECRET_TOKEN`.

```javascript
const hash = crypto
  .createHmac('sha256', process.env.ZOOM_SECRET_TOKEN)
  .update(payload.plainToken)
  .digest('hex');

return res.json({ plainToken: payload.plainToken, encryptedToken: hash });
```

A handler recognizes the challenge by its event name, `endpoint.url_validation`.